`get_next_page()` is one of three paging methods on a page returned by `list()` in the Anthropic Python SDK; the others are `has_next_page()` and `next_page_info()`. Together they give manual control as an alternative to auto-pagination. The page also exposes two attributes: `data`, the items of the current page, and `last_id`, the cursor. Here they are used on a listing of Claude Message Batches:

```python
first_page = client.messages.batches.list(limit=20)
print(len(first_page.data), first_page.last_id)

if first_page.has_next_page():
    second_page = first_page.get_next_page()
```